**Jason Clinton on designing for evolving model intelligence**

Jason Clinton, Deputy CISO at Anthropic, advises designing an agent security program for where the model will be in six months. A program designed for what the model can do today, he writes in his CISO guide to agentic AI, will be behind by the time it launches. Increased model intelligence enables more degrees of freedom and makes elaborate scaffolds with meticulous prompts obsolete. An organization that leans on those scaffolds as controls will see them cut out of agents in future generations of internal applications, which leaves it without a control point.